A game studio's producer has two staffing changes this week. One programmer's membership in the prototyping workspace needs editing, and a contractor whose engagement ended should be taken out of it. She asks which Claude API calls handle one person at a time.

In the Claude API's beta organization endpoints, a single workspace member has its own path, built from the workspace ID and the user ID. Three methods work on it:

```
GET    /v1/organizations/workspaces/{workspace_id}/members/{user_id}
POST   /v1/organizations/workspaces/{workspace_id}/members/{user_id}
DELETE /v1/organizations/workspaces/{workspace_id}/members/{user_id}
```

`GET` is Get Workspace Member and retrieves the member. `POST` is Update Workspace Member, which is the call for the programmer. `DELETE` is Delete Workspace Member, which is the call for the contractor. An update here uses `POST`, with `{user_id}` in the path identifying whose membership changes.